Instead of asking "should we build this?", a founder can ask whether a critical mass of users have reported that the product gives them no value without the addition. Getting to that test takes a document prepared before any building starts, which records the product's functions, its deliberate omissions and the specific real-user evidence that would warrant something new. In the Founder's Playbook, Anthropic's guide for AI-native startups, this written scope definition is the remedy for scope creep, the spread of a product beyond its original boundaries.